If a removal request reaches the Claude API while another change to the organization's members is underway, the Remove User endpoint rejects it with HTTP status 409. Sending the same DELETE again after the other change has finished is the prescribed response. In the body of that 409 reply, `error.details.error_code` reads `concurrent_membership_change`.